**Q: When reg-gap-analysis researches an AI regime, what's the difference between "scope" and "applicability thresholds"?**

They are two separate items in the research framework of the reg-gap-analysis skill, part of the ai-governance-legal plugin in anthropics/claude-for-legal. Scope means who is covered: provider/builder, deployer, distributor or user, along with any sectoral carve-outs, which are exceptions for particular sectors. Applicability thresholds are the measures that decide whether a regime reaches a given company or system. The skill lists six possible bases for them: revenue, user count, headcount, compute, model category and affected-population size. Claude is told to identify both items for each regime that it researches before running the gap analysis.